Two secret strings are about to be generated at a map-printing business, and the Owner wants to know how much damage each could do if it leaked. They belong to the link between claude.ai and a print-queue MCP server.

A Claude Enterprise MCP tunnel has two kinds of token, with different powers. The connect token is used by the tunnel client, and any tunnel client that connects with it can receive any request for the tunnel. The setup token concerns trust: whoever holds it can add or revoke a certificate authority (CA) on the tunnel.

claude.ai shows each token a single time, at creation, so the Owner copies it right away. Both tokens travel to the engineer through the organization's secrets manager. The setup token isn't created at all when the engineer uses their own certificates.